**How the ip-legal cold-start interview paces its questions**

The ip-legal plugin in Anthropic's claude-for-legal repository works from a practice profile, a plain-text description of how a particular intellectual property practice operates. The cold-start-interview skill gathers the material for that profile, and its script sets rules for how Claude should ask.

The opening message tells the user to expect about ten to fifteen minutes. Questions arrive in batches, and afterward the user is asked to point to practice documents that already exist: a portfolio list, brand guidelines, a cease-and-desist (C&D) template and an open source (OSS) policy. The purpose is to extract positions from those documents so that nobody has to re-type them.

The same preference runs through the individual questions. Claude is told to assume that a company description, playbook, escalation matrix, style guide, jurisdiction list or matter portfolio is already written down somewhere. Whenever an answer would run longer than a sentence, the default request is "Paste a link or a doc, or give me the short version."

Batch size is capped at 2-3 answerable prompts per turn, and subparts count toward the cap. A single question with 5 subparts is therefore 5 questions. The practical test is whether the user can answer without scrolling, and structured tap-through questions are preferred where possible because they need neither scrolling nor typing.

Some questions cannot be answered with a tap. For these, the skill has Claude announce, "This one needs a typed answer — I'll wait," and hold the next question until a response arrives. For uploads and seed documents the user has three choices: paste the contents, share a file path, or say "skip for now." A skipped document is flagged as a gap in the practice profile so it can be filled later.